A platform engineer at a travel startup watches her gateway's logs and sees that the Claude app never asks for the model list at launch. She never switched that lookup off, so she suspects a bug.

Claude Desktop on 3P is working as designed. The key `modelDiscoveryEnabled` (since version 1.8089.0) populates the model picker from the provider at launch, and unset means on. One exception applies while it is unset: with a gateway or the Claude API, also on AWS or Google Cloud, the app skips discovery when `inferenceModels` is set without tier aliases. A tier alias is a short name such as `sonnet`, which needs discovery.

Her `inferenceModels` value holds only full IDs, so the exception applies:

```json
["claude-sonnet-5", "claude-opus-4-8"]
```